**The placeholder isn't replaced in a service's own key header**

Suppose an agent on self-hosted Claude Managed Agents sends its environment variable credential in a header particular to the service that it calls. With default settings the egress gateway, the proxy that substitutes real secrets for placeholders, doesn't swap the value there, since it handles `Authorization` alone. The fix is to name the extra header together with `Authorization` in the list of swappable headers. Compose deployments set that list in `.env` as `CMA_EGRESS__SWAP_HEADER_NAMES`, and the server setting is `egress.swap_header_names`.